A portfolio analyst checking concentration sees `0.2479` beside a client's largest stock. Is that a quarter of one percent, or a quarter of everything in the account?

It is neither. Schwab's "percent of account" figure is a fraction from 0 to 1. It is a share of the account's long securities market value, not of the account's total value. So `0.2479` means 24.79% of the securities held long.

The Schwab read rules in Anthropic's Claude for Financial Advisors plugin tell Claude to carry the figure as given and never convert it. Claude is to put two values beside it: the position's market value and the account's long securities market value. With those in view, the analyst can see what the fraction is measured against.